Version 0.124.0 of the `anthropic` Python SDK is the minimum for working with Claude's uploaded files without a beta header. With that release or a newer one installed, a program creates an ordinary client and uploads directly, since the Files API has left beta:

```python
import anthropic

client = anthropic.Anthropic()
stored = client.files.upload(
    file=("report.pdf", open("report.pdf", "rb"), "application/pdf"),
)
```

The namespace that makes this possible is `client.files`, the Python SDK's access point for the Files API.